The GitHub MCP Server in a Model Context Protocol (MCP) setup contains tools like `get_repos()` and connects directly to GitHub's API. All GitHub-specific implementation details are handled there. The developer's own server sits in the middle, exchanging messages in both directions with Claude on one side and with the MCP Server on the other.